A CAD administrator is asked to let an assistant produce twenty versions of a fixture plate. Before agreeing, he wants to know the order of operations for each one.

The design-space-explore skill in Anthropic's Claude for Manufacturing plugin applies each confirmed parameter set one variant at a time. It follows the sequence in `adapt-prior-model.md`, where the base is the original model that the variants derive from:

1. Open the base model read-only.
2. Save it as the variant's new document, or as its named configuration.
3. Apply the parameters.
4. Verify the result.
5. Confirm that the base did not move.

The parameters are applied only after the new document or configuration exists, and each variant ends with a check on the original. All twenty fixture plates go through these same five steps in turn.